**For the noise figure on our Claude prompt comparison, I took the standard deviation of the per-case scores. Is that the right quantity?**

No. The quantity you want is the noise floor on your target metric, defined as the half-width of the paired-difference 95% confidence interval. "Paired" means that the two variants are compared on the same cases, and the half-width is the ± part of the interval.

It is tied to the current n × R, where n is the number of cases and R is the number of reps (repeat runs of each case). Compute it from the baseline run at the rep count that run actually used. If the baseline ran each case twice, R is 2, even if you intend to run more reps later.